**Where the orchestrator and worker calls are coordinated**

Calling the planning LLM and then each worker LLM in the right order is the job of one Python method in the Claude Cookbook orchestrator-workers recipe (December 19, 2024). That method accepts a task string and an optional context dictionary and returns a dictionary. It is `process()`, defined on `FlexibleOrchestrator`, a class built from an `orchestrator_prompt`, a `worker_prompt` and, if desired, a `model`.

```python
def process(self, task: str, context: dict | None = None) -> dict:
    context = context or {}
```